Step 2 of the Zoom plugin's Video SDK Android runbook, "Confirm Required Credentials," lists three things to verify. The Video SDK app credentials, meaning the SDK Key and Secret, are stored server-side. The session JWT token is generated by the backend. The session fields, which are `sessionName`, `userName` and role type, are resolved before the join. The runbook is part of the partner-built Zoom plugin in Anthropic's `anthropics/knowledge-work-plugins` GitHub repository.